**Q: A few of our engineers pointed Claude Desktop at Amazon Bedrock themselves. Will that survive if we roll out the org sign-in restriction?**

No. Once you deploy `forceLoginOrgUUID` in the Claude Desktop policy, the app disregards any third-party inference configuration that people set up on their own inside it, starting from the next launch. To keep those engineers on Amazon Bedrock, deploy a configuration for it to their computers in that same Claude Desktop policy. The same fix applies to people using Google Cloud's Agent Platform, Microsoft Foundry, or an LLM gateway. Check for this case before the key goes out.